**I've been teaching myself on and off for a couple of years and I know O'Reilly mostly as a book publisher. If I add the O'Reilly plugin from the Claude marketplace, I assume I'll only get book suggestions back. Is that right?**

No, books are just one of the formats. According to the O'Reilly listing in the Claude marketplace, you tell Claude what you're looking for and get top recommendations for O'Reilly books, video courses, upcoming live events, curated learning plans, "and more." Someone who learns better by watching could be pointed to a video course, and someone who wants a prepared path could be pointed to a curated learning plan. The listing's only instruction for getting these recommendations is to tell Claude what you want.